Beta headers on Claude Platform open access to two kinds of things: experimental features and new model capabilities. They do so ahead of the point at which those additions become part of the standard API. One example is `managed-agents-2026-04-01`, the beta header required for the agent toolset, the built-in tools of Claude Managed Agents.